Faced with a long API manual for a hotel's property-management service, a consultant has to decide what to look for in it and which operations to expose to an AI agent first.

Step 1.4 of Anthropic's mcp-builder skill, Plan Your Implementation, covers this for MCP (Model Context Protocol) servers; the skill is in the anthropics/skills GitHub repository. The first part is understanding the API: review the service's API documentation to identify key endpoints, authentication requirements and data models, using web search and WebFetch as needed.

The second part is tool selection. The skill says to prioritize comprehensive API coverage and to list the endpoints to implement, starting with the most common operations. The consultant's plan would thus be an ordered list of endpoints that aims at broad coverage, with the hotel's most common operations at the top.